**Creating Azure pools where restricted sandboxes can start**

In `closed` or `gateway` egress mode, a self-hosted Claude Managed Agents sandbox refuses to start when a DNS proxy on its AKS node answers. Azure may have switched that proxy on without being asked, so each pool able to host sandboxes or the egress gateway needs it disabled. For a pool not yet created, save Microsoft's configuration template as `localdns.json`, set the top-level `mode` to `Disabled`, and add `--localdns-config ./localdns.json` to `az aks nodepool add`. The proxy is called LocalDNS.